**Joining a Zoom Video SDK session from Unity: where the example is**

A Unity developer who wants sample C# for entering a Zoom Video SDK session can find it in the anthropics/knowledge-work-plugins repository, under the partner-built Zoom plugin for Claude. Given a session name and a user name, the sample method fetches a token, joins, and starts audio and video. Its signature is:

```csharp
public async Task JoinVideoSession(string sessionName, string userName)
```

The file is `partner-built/zoom-plugin/skills/video-sdk/unity/examples/session-join-pattern.md`, part of the video-sdk skill, and its title is "Unity Session Join Pattern".